**Q: My machine has no OS keychain. mcpdo just keeps tokens in memory then, right?**

It doesn't. On a host with no OS keychain, `mcpdo`, the experimental connection client in the `@modelcontextprotocol/inspector` package, stores tokens in the shared `secrets.json` file and never in memory. The reason is its architecture: the `mcpdo` commands you run and the background daemon that holds connections, `mcpdod`, are separate processes.

Be aware that `secrets.json` is plaintext unless you supply a key. To review or remove what's stored, `mcpdo auth/list` shows the credentials and `mcpdo auth/clear <url-or-name>` clears one.